A wine importer's architecture diagram has three blank boxes: one for isolating each agent run, one for connecting the agent to inventory tools, and one for kicking off a weekly stock review. The developer's fallback is to write all three by hand.

Claude Managed Agents on Amazon Bedrock (beta) works with an AWS service for each box.

1. **Isolation.** Amazon Bedrock AgentCore Runtime runs the agent's built-in tools in the importer's AWS account and gives every session a container of its own.
2. **Tool connections.** Amazon Bedrock AgentCore Gateway is how agents get their MCP tools. The session's IAM role and the gateway's own authorization control access to them.
3. **Timing.** Amazon EventBridge Scheduler can start sessions on a schedule, which suits the weekly review.

AWS's guide to Claude Managed Agents has the integration details for the account, IAM roles and sandbox.